Amara manages identity at a publishing house. Her per-person Claude report works for most staff, but a few people's Claude Desktop and Cowork records have no stable user identifier, while their email addresses show up normally.

The missing attribute is `enduser.sub`, which holds the `sub` (subject) claim from the identity provider for sessions signed in through the Claude apps gateway. The gateway leaves it off when the subject:

* is longer than 255 characters once percent-encoded
* contains a space or a character outside printable ASCII
* contains one of `,` `;` `=` `\` `"` `%`

Amara checks the affected accounts and sees subjects containing `=` and `,`. Their Desktop and Cowork telemetry keeps its other attributes, so she can report on those people by `user.email`. Had the attribute been missing for everyone, she would check the gateway server, where `enduser.sub` needs Claude Code v2.1.274 or later.